**`continue_conversation=True` (Python) and `continue: true` (TypeScript) after a restart**

`continue_conversation=True` in the Python Claude Agent SDK, and `continue: true` in the TypeScript one, resume the most recent session in the directory. A session is the conversation history the SDK wrote to disk during an earlier run. No session ID is needed, which makes this option the way to pick up where you left off after a process restart. In Python it is a field of `ClaudeAgentOptions`:

```python
from claude_agent_sdk import ClaudeAgentOptions

options = ClaudeAgentOptions(continue_conversation=True)
```